A developer on a financial-news digest wants a short list of Claude models that still answer on the Claude API but are being phased out, so she can search her configuration files for them.

Anthropic calls that state Deprecated: still functional, no longer recommended. Two models are listed in it:

- `claude-opus-4-5-20251101`, deprecated November 23, 2026, with a retirement date of January 22, 2027.
- `claude-mythos-preview`, deprecated June 9, 2026, with its retirement date to be announced.

The Claude Opus 4.5 retirement includes the undated ID `claude-opus-4-5`, so she should search for that too. Its recommended replacement is `claude-opus-5-6` or `claude-opus-5-5`. On Microsoft Foundry, Claude Opus 4.5 retires February 22, 2027, for Azure subscriptions that sent it requests before January 22, 2027. Partner-operated platforms, such as Amazon Bedrock, set their own dates.